**How `aud_tenant` completes the issuer**

In a workload authorization grant (beta, Claude Managed Agents), `aud_tenant` supplies what the issuer URL can't. The issuer identifies your organization and is the same for every account you have, while a single authorization server often serves many accounts. The field name is short for "audience tenant": the audience is the authorization server that receives the grant, and the tenant is your account there. With it set on the `wag` credential, that server can issue the access token for the correct account.